Logs already pulled by an executor model implicate a timeout, yet the advisor model recommends chasing a permissions bug. Quietly dropping the timeout theory would be a mistake, since the advisor had those logs in the transcript and may simply have given them too little weight. Raising the disagreement in one further consult costs less than pursuing the wrong branch. Anthropic's Haiku coding prompt, written for Claude Haiku 4.5 on the Claude API's beta advisor tool, names this step a reconcile call.